A backend developer's first draft begins by naming every class and tool that his notebook will wire together, and a colleague says she cannot tell why she should keep reading. The cookbook-audit style guide in the anthropics/claude-cookbooks repository addresses this kind of opening. It states the purpose of an introduction this way: "Frame the notebook around the problem being solved and the value delivered, not the machinery being built." An author has two acceptable ways to start, in the guide's words: "You can lead with a problem, or a value, but not with the machinery." To follow it, the developer moves the list of classes and tools out of his first lines. He begins either with the difficulty that his readers face or with what they gain by solving it.